A developer at a property management firm has an email service that fires off rent reminders, but when a tenant writes back with a question, the software cannot follow the exchange. He wonders whether any email tool for AI agents treats replies as part of the job. AgentMail, a connector in the Claude marketplace that gives agents their own inboxes, makes that distinction in its listing. According to the listing, traditional email APIs are built for one-way notifications, while AgentMail is built for two-way conversations. The listing says an agent can read an incoming thread, understand it, and respond in context, "just like a person would." For the developer, that means the tenant's reply arrives in the agent's inbox as part of a thread, and the agent can answer with the earlier messages in view.